**I'm an Enterprise admin. Can I wipe a member's local Cowork history from our side, or will Anthropic's retention policy clear it out eventually?**

Neither. In a local session, where Claude's work runs on the user's own computer, Claude Cowork keeps the conversation history on that computer. Anthropic's standard data retention policies don't govern that data, and admins have no way to manage or delete it centrally.

What you can do as a Claude Enterprise admin is retrieve that content through the Compliance API. Retrieval is where it stops for now, because deletion endpoints for local sessions aren't available yet.